**Q: Out of curiosity, which problem gave the people who wrote the Zoom Windows SDK skill the most trouble? I'd guess it was the header build errors.**

It wasn't the build errors. The authors of the zoom-meeting-sdk-windows skill, part of the partner-built Zoom plugin in Anthropic's knowledge-work-plugins repository, named the missing Windows message loop. They wrote that it "was the hardest bug to find during development" and that it took about 2 hours.

The symptom is that callbacks from the Zoom Windows Meeting SDK don't fire, because the SDK requires a `PeekMessage()` loop. The authors documented the cause, the correct implementation and the diagnosis in `troubleshooting/windows-message-loop.md`. The header problems have a separate Build Errors Guide.